The `archive` method under `client.beta.agents` takes the ID of a Claude Managed Agents agent and archives that agent. In the Ruby SDK the ID is a positional argument, written `agent.id` when the agent object is at hand. The call returns an object with an `archived_at` timestamp, which `.iso8601` turns into a formatted string.

```ruby
archived = client.beta.agents.archive(agent.id)
puts "Archived at: #{archived.archived_at.iso8601}"
```